Past reports from Daniel, a technical program manager, drew two complaints: there were no charts, and readers could not trace claims about finished work back to real tickets. He wants the next report on his team's AI-assisted coding to address both.

The Claude Code ROI report generation prompt in the GitHub repository anthropics/claude-code-monitoring-guide ends with two instructions that match those complaints:

```
Use Mermaid diagrams for visualizations. Reference specific Linear ticket IDs where relevant.
```

The first names Mermaid diagrams as the format for visualizations, which the prompt requests in its cost analysis part. The second tells Claude to cite the identifiers of specific Linear tickets where they are relevant. Ticket data comes through the Linear MCP, Claude Code's connection to Linear, which has to be configured first. Daniel keeps these two sentences at the end of the prompt he passes to `claude -p`.